**Thinking of pasting a few bloated replies into my Claude Sonnet 5 prompt under the heading "never write like this." Good way to curb over-explaining?**

Flip it around and show replies you do like. For Claude Sonnet 5, positive examples that demonstrate the right level of concision tend to be more effective than negative examples, and more effective than instructions listing what not to do.

Adding prompt instructions for a specific kind of verbosity, such as over-explaining, is the right idea, and the form they take affects how well they work. Take one of those bloated replies, rewrite it at the length and level of detail you want, and include that version next to its question as a model answer. This is a tendency and not a guarantee, so measure the effect of the change on your own traffic.